**Meaning of `user_profile_billing_not_authorized` and where to start**

`user_profile_billing_not_authorized` (HTTP `403`) says that no connection allows the request to bill the user profile named in it. The Claude API gives no reason in the response. In linked billing, a Claude Platform OAuth beta feature, begin with the request itself. It must name the profile that this customer linked. It must authenticate with that connection's access token, or as the operator service account of the app that the customer linked through. A request that breaks either rule needs correcting, and creating a new connection won't help.